An environment key belonging to a self-hosted Claude Managed Agents server needs replacing if a developer's worker sent it to `api.anthropic.com`. The misrouting can occur when `ANTHROPIC_BASE_URL` is not set to the server's URL, because `ant beta:worker` commands ignore `--profile`, and any key in a request goes wherever the request goes. With the variable set in the terminal, those worker commands reach the self-hosted server.